The pre-install checklist for Anthropic's MCP tunnel Helm chart (Claude Platform, research preview, access by request) has five entries:

1. A tunnel, or programmatic access so that the chart's setup hook can create one.
2. A way for the chart to authenticate to the Tunnels API, either programmatic or manual.
3. A Kubernetes cluster that you can deploy to with `helm` and `kubectl`.
4. Outbound network connectivity from that cluster to `api.anthropic.com` and the tunnel edge.
5. One or more MCP servers, already running and reachable from the cluster at the addresses you list under `gateway.config.routes`.